The test that governs a worker's status for federal payroll tax may not be the one that governs state wage/hour, unemployment or workers' compensation, according to Anthropic's employment-legal plugin. FLSA (Fair Labor Standards Act) wage/hour and benefits eligibility are two more purposes a classification may need to serve. Because these purposes often fall under different tests, whose answers can diverge, Claude is told to handle each one on a separate track. The instruction is part of the plugin's worker-classification skill in the claude-for-legal repository.